To serve many Slack workspaces from one app, the bridge between Slack and Claude Managed Agents needs a bot token for each team in place of one fixed value. The `skill.md` for the `managed-agents/slack` quickstart in anthropics/claude-quickstarts says to add Slack's OAuth flow and to keep tokens in a per-team store that replaces the static `SLACK_BOT_TOKEN`. The store's key is the team value saved in each Managed Agents session's metadata when the session is started, `metadata.slack_team`.